**Worked example: reading an outline scaffold from the claude-for-legal law-student plugin**

Suppose a first-year student is using the law-student plugin from Anthropic's claude-for-legal repository to outline a course. At first run she completed the setup interview and pointed it at outlines she had already written, since case briefs and outlines in this plugin follow the student's own format.

```
/law-student:cold-start-interview
/law-student:outline-builder [subject]
```

During that interview she also chose a learning style, drill-me or explain-to-me. The choice is set at cold-start, and she can switch it for any session.

The outline-builder skill gives her a scaffold of topics, sub-topic slots and case placeholders. Four kinds of bracketed marker can appear in it, and each asks something different of her.

1. Under one topic she finds `[GAP — fill from class notes]`. The skill has no reliable source for that topic and will not invent a rule, so she writes the rule in from her notes.
2. Another entry reads `[NEEDS CASES — rule stated but no illustrating case]`. The rule is in place, and what is missing is a case that illustrates it.
3. A third area shows `[CHECK CLASS NOTES — professor may have emphasized something here]`. What her professor stressed matters for this material, and the skill cannot know it.
4. The last flag is `[EXCEPTION UNCLEAR — casebook mentions an exception, find the rule]`. An exception is known to exist, but its detail has not been resolved, so she has to track down the rule.

All four markers come from outline-builder, and each one leaves the remaining work to her.